Truncating or compacting a conversation moves blocks to new positions, so a count of dropped thinking blocks based on position registers the same block more than once. For Claude API preserved-thinking measurements, where blocks failing the conversation prefix check are dropped under `drop_block`, the stable identity is the block's own content. Look up each `input_transformations` entry's `path` in the body that was actually sent, and use what you find there as the key: `signature` for a `thinking` block, `data` for a `redacted_thinking` block.